At a small biotech firm, the head of discovery watches her scientists spend weeks on each target assessment, stitching evidence into slide decks by hand before any compound work begins.

The ToolUniverse integration for Claude is aimed at pharmaceutical and biotech companies like hers. They can use it to streamline drug development pipelines, enhance target identification, improve compound design and optimization, and run virtual drug screening. It also accelerates report generation and target assessment, de-risking and validation.

It is a desktop extension in the Claude Desktop App. On Team and Enterprise plans, an Organization Owner makes it available under Admin settings > Connectors, on the "Desktop" tab. If the Allowlist that restricts extensions is on, the Owner clicks "Browse", searches for "ToolUniverse", selects it, and clicks "Add to your team". Scientists then install the extension from inside the app.